The Messages API, at `/v1/messages` with the `thinking` parameter, is the only Claude Platform product that can turn off thinking, and only on select models. The request sets `thinking.type` to the value the model accepts. Managed Agents keeps thinking always on and uses effort instead. This Python SDK request targets Claude Haiku 5.5, which takes `"disabled"` at `high` effort or lower:

```python
import anthropic

client = anthropic.Anthropic()

response = client.messages.create(
    model="claude-haiku-5-5",
    max_tokens=1024,
    thinking={"type": "disabled"},
    messages=[{"role": "user", "content": "Reply yes or no: is 91 prime?"}],
)
```